Freelancer Dele reused his website's stylesheet for a currency-converter widget in Claude. The stylesheet fills the page with off-white, and now a pale slab covers the chat behind the converter. He tried tinting it to approximate the conversation's color, which looked wrong as soon as he switched to dark mode.

The converter is an MCP App, rendered by Claude in a sandboxed iframe whose surrounding frames are already transparent. Any opaque background on `<html>` or `<body>` hides Claude's chat surface, so the fix is to stop painting and set both elements explicitly to `transparent`:

```css
html,
body {
  margin: 0;
  background: transparent;
}
```

Both elements matter, since a fill on either one blocks the view. If a white or near-black backdrop remains, the document head also needs `<meta name="color-scheme" content="light dark" />`.